For a fully supported (Active) Claude model, Anthropic lists no deprecation date and gives retirement only as a tentative "not sooner than" date. A team wanting the most distant such date on the Claude API or another Anthropic-operated platform has two tiers at the top. November 9, 2027 belongs to `claude-fable-5-2` and `claude-mythos-5-2`. December 21, 2027, the furthest out, belongs to `claude-sonnet-5-6` and `claude-opus-5-6`. Schedules on partner-operated platforms are set separately and can differ.